Sign-in connection is the term for what signing in with Claude (beta) creates when a sign-in includes offline access. Offline access is the option that an app asks for in order to get new ID tokens after the first login with a Claude account. Control over the connection is shared: the developer can end it, and the user can end it too.